**Planning with Sonnet, executing with Haiku**

Splitting work so that Sonnet handled plan mode and Haiku handled execution was called SonnetPlan, and it was the default for the model added to the Claude Code model selector in 2.0.17: Haiku 4.5. That release did not yet upgrade Bedrock and Vertex, the third-party (3P) providers, automatically. A manual upgrade there meant setting this variable:

```
ANTHROPIC_DEFAULT_HAIKU_MODEL
```

Pro users gained Haiku 4.5 as an option in Claude Code 2.0.21.